# Deciding how to set up Claude in Chrome

Claude in Chrome is Anthropic's extension that lets Claude act in the browser on a user's behalf. The following questions cover access and control.

**Does the plan include it?** All Max plan subscribers received it in beta on November 24, 2025, after three months of testing, by which time scheduled tasks, multi-tab workflows and smarter navigation on everyday sites had shipped. An editor's note on Anthropic's announcement explains that its references to Max from before October 30, 2026 include what are now the Max and Ultra plans. Pro, Team and Enterprise followed on December 18, 2025, extending the extension to all paid plans, and an undated update says it is now generally available.

**Is this an organization-wide decision?** On Team and Enterprise plans, admins can turn the extension on or off for the whole organization and configure allowlists and blocklists of sites.

**Which sites should Claude reach?** Anthropic describes permissions as the first line of defense against prompt injection, in which hidden instructions trick an AI into harmful actions. A user can grant or revoke Claude's access to a specific website at any time in Settings. For the August 2025 pilot, Anthropic recommended starting with trusted sites and avoiding sites that involve financial, legal, medical or other sensitive information.

**How much should Claude do without asking?** As described in August 2025, Claude asks the user before high-risk actions such as publishing, purchasing or sharing personal data. Users could opt into an experimental "autonomous mode," in which Claude still maintained certain safeguards for highly sensitive actions.